`effort` and `version` were the two Claude Managed Agents agent fields affected by the July 22, 2026 release. The first, an effort level for the agent's model configuration, could be passed inside the `model` object when creating an agent. The second became optional when updating an agent. An update that includes `version` uses optimistic concurrency, meaning that a mismatched version returns a 409 error. An update that leaves it out is applied unconditionally.